**Q: I keep seeing "Customer Support" listed among Claude plugins. What is it, in a nutshell?**

Customer Support is a plugin in the Claude marketplace that turns Claude into a support co-pilot for a support team. Its work covers much of a ticket's life: it triages tickets, researches customer context, drafts responses and escalates issues that need engineering or product attention. After a case is closed, the plugin can turn the resolved issue into self-service content, which builds up the team's knowledge base. Each of these jobs has its own slash command, such as `/triage` for sorting tickets and `/kb-article` for writing knowledge base content.